A logistics company lets Claude look up shipments through a Claude Enterprise MCP tunnel. The install worked for months. After a storage incident, an engineer ran the tunnel's setup again, and an Owner now sees an entry nobody expected under **Certificates** on the tunnel's page (**Organization settings > Tunnels** in claude.ai).

That entry is a certificate authority (CA) that setup added. Setup keeps a CA that it finds in storage, so a new one on a previously working install means the stored CA was lost. The repair is to switch the install to the added CA: serve the new server certificate, confirm the CA, then revoke the old one.

Research preview tunnels in claude.ai follow this repair only on release 3.0.0 or later. On earlier releases, upgrade from research preview or contact your Anthropic account team.